**Revoke token (Claude Code self-hosted environments)**

**Revoke token** is an option in a session's menu on the **Activity** tab. Once it is selected, no runner can resume that session. It is the first action to take after a suspected session compromise in a Claude Code self-hosted environment, and it comes before stopping the session's runner and before revoking the environment secret, the credential that registers runners. Self-hosted environments are in public beta on Team and Enterprise plans.